**Q: I'm new to this. If the Daily brief agent wakes up on a schedule, how does it remember anything from yesterday, and what stops it from running up a bill?**

Every scheduled run of the Daily brief agent, a quickstart for Claude Managed Agents, is a fresh session. The cron schedule in `deployment.md` starts it, and it follows the run steps written in `agent.md`. Spending is limited by a budget of $5 per run.

Continuity comes from two memory stores mounted into the session. The agent reads `/mnt/memory/preferences/preferences.md` from a read-only store, so it cannot edit your preferences. It reads and writes `/mnt/memory/state/`, which holds its bookmarks, ledger, notes and run records. Each source has a bookmark so a late or skipped run loses nothing, and the ledger stops it repeating yesterday's items.